# Checklist: setting up your terminal for Claude Code

Work through these items once on a new machine. Every command is typed inside a Claude Code session.

- [ ] **Choose a terminal.** The Claude Code team recommends Ghostty, because it offers synchronized rendering and 24-bit color.

- [ ] **Make Shift+Enter insert a newline.** Run `/terminal-setup` if you work in an IDE terminal, Warp or Alacritty. Skip this item in Apple Terminal, which `/terminal-setup` does not support.

- [ ] **Match the theme to your screen.** Run `/config` and select light or dark mode.

- [ ] **Turn on Vim keybindings, if you want them.** They are also in the configuration menu, under `/config` → Editor mode.

- [ ] **Generate a status line.** `/statusline` builds a custom one based on your `.bashrc` or `.zshrc`. It can display the model, the directory, the remaining context, the cost or anything else you want in view.

- [ ] **Remap keys.** `/keybindings` can remap any key. The mappings are stored in `~/.claude/keybindings.json`, and they live-reload.

The four commands, in order:

```
/terminal-setup
/config
/statusline
/keybindings
```

Three of these items affect the keyboard, and they are easy to confuse. Shift+Enter for newlines comes from `/terminal-setup`, Vim-style editing comes from Editor mode in `/config`, and remapping an individual key comes from `/keybindings`. Run `/help` whenever you need to see which commands are actually available in your session.